The verification gates of the k12-check-for-understanding skill (from Anthropic's anthropics/k12-teacher-skills repository) operate on files that already exist in `$OUTPUT_DIR`. If Claude is still composing items, it is early and should finish both files, read them back and work from that text. The skill's reasoning is that by then the author knows which answer was meant, so a keyed item, one with a marked correct answer, looks fine even when two choices are correct. For that reason the gates read each item back as text and require writing things down.